Two installs of a Claude Enterprise MCP tunnel in the same cluster or on the same host both count when you account for the tunnel's certificate authorities (CAs), and so does a stopped install. Address a Helm install by its own name and cluster context, and a Docker Compose install by its own deployment directory. An added host shares the CA of its first host. These rules govern the step of printing CA fingerprints for an Owner to compare.